**Service account endpoints in the Claude API: authentication**

The service account endpoints in the Claude API's Organization group all share one authentication rule. Each call needs an OAuth access token that carries the `org:admin` scope. Such a token comes either from the `ant` login command shown below or from a workload identity federation (WIF) rule. Admin API keys are not accepted on any of these endpoints. The rule covers the paths under `/v1/organizations/service_accounts` as well as those under `/v1/organizations/workspaces/{workspace_id}/service_accounts`.

```
ant auth login --scope org:admin
```